**Keeping a value between sessions in a Claude Code mod**

Suppose a Claude Code mod saves a value in one local session and wants it back in a later local session on the same machine. The mods API, which hooks receive as their first argument `$`, has a place for this: JSON values saved under keys, in a store that belongs to the mod's plugin. That store is the `$.store` namespace.